**Hooks for non-git worktrees in Claude Code**

Hooks let Claude Code's worktree feature work with a version control system other than git. A worktree gives each Claude Code session a separate working directory, so that parallel sessions edit separate copies of the files. Claude Code's own logic for this is based on git. On another version control system, you configure hooks, and those hooks replace the git logic.